Growing an application on Amazon Bedrock from a single datetime tool to several tools does not call for a new control flow. Claude may mix tool requests and direct answers in any order, and one piece of code covers every such mix, since it only asks whether Claude stopped with "tool_use". That reusable piece is the conversation loop driven by Claude's stop reason.